Two contributors to a negotiation-practice app disagree over whether their saved conversations are stored correctly. One sees a rendered page, the other only links to files, and each describes a different test.

Both can be right, because the per-round trace spot-check in the claude-api skill's hill-climbing loop (`/claude-api hillclimb`) depends on the report builder. A trace is the saved transcript of an eval case. With the full viewer, `build-report.mjs`, one transcript is opened and should appear as distinct turn cards; a single text blob fails the check. With the lite report from `build-report-lite.mjs`, a linked trace file is opened and should be a JSON list of `{role, content}` turns.

The contributor with the full viewer has one more tool, which flags the common trace-format mistakes without rendering anything:

```
build-report.mjs <flow> --check
```